A skeptical co-founder doubts the eval gains on a Claude-powered pet-care Q&A app. Couldn't the agent steering the work have seen the held-out questions and tuned for them?

The design of eval hill-climbing rules this out by separating two roles. The outer session, which runs the loop, does not read transcripts itself; when choosing changes it sees scores only. Transcript reading falls to an analyzer subagent, and the analyzer is given nothing but the train split, the cases set aside for inspection. The test split is scored every round but never opened by the analyzer. This separation is the data-isolation guarantee: nothing from the held-out test set can leak into a proposed change, because the thing proposing changes never sees anything but train. The figure to show the co-founder is the test-set delta versus the starting point.